**Q: We use Claude Code through Amazon Bedrock. I assumed the August 2026 auto mode announcement flipped the default for us on the same day as the Pro and Team plans. Is that so?**

It did not. As of Anthropic's August 7, 2026 announcement, auto mode (which screens tool calls with a classifier in place of permission prompts) remained opt-in on Claude Enterprise, the Claude API, Claude Platform on AWS, Amazon Bedrock, Google Cloud's Agent Platform, and Microsoft Foundry. The reason given was to allow admins time to review the change. Anthropic said that, working with its cloud partners, it planned in the coming month to make auto mode the default across all of these and to stop charging for the classifier's token overhead. In the meantime, Enterprise admins could make it the default through managed settings.